A crossword app's developer thinks of the hint assistant's settings as a database row: change a column and the old value is replaced. After she shortens its instructions, she is surprised that a number attached to the assistant is different from before.

Claude Managed Agents does not work like an overwritten row. An agent, the persistent object on which model, system prompt and tools are set, is immutable per version. Nothing inside an existing version is edited in place. When an update changes the agent, the platform creates a new version, and the number she noticed belongs to it.

In the Anthropic Go SDK, the change goes through `client.Beta.Agents.Update`, and the returned object's `Version` field gives the new number. To see the whole series of versions for the hint assistant, she calls `client.Beta.Agents.Versions.ListAutoPaging` with the agent's ID.